**Q: Anything I should know before using Claude for PowerPoint on sensitive or regulated content?**

Follow your organization's data handling policies. That guidance applies whenever the content you work on with Claude for PowerPoint is sensitive or regulated. The add-in can work with the presentation itself, with reference files uploaded through the plus button, and with data from connectors, which are integrations with tools like Google Drive, Notion or Confluence. If any of that material is sensitive or regulated, check what your organization's policies say about handling it and follow those rules when you use the add-in.